For Resumable Messages on the Claude API, adding `fallbacks` (server-side fallback, in beta) has two consequences. A fallback model that takes over starts the interrupted text again, so it doesn't continue from where the text broke off. In addition, two kinds of resuming request get no fallback at all: one that resumes after `max_tokens`, and one that resumes after the server timeout.